**Q: I'd rather have Claude Code read files itself than send Explore or Plan off to do it. I thought the only option was denying the whole Agent tool, but I still want my other subagents.**

There's a narrower switch. Set this environment variable:

```bash
export CLAUDE_CODE_DISABLE_EXPLORE_PLAN_AGENTS=1
```

It removes only the built-in `Explore` and `Plan` subagents, which handle codebase search and implementation planning. Claude then reads and explores files directly instead of delegating to them. The variable requires Claude Code v2.1.198 or later.

Adding `Agent` to `permissions.deny` is the broad option: it stops Claude from using the Agent tool to start built-in subagents or your custom ones, which is more than you want here.